**Q: So even the Below worksheet ends with an open-ended question in `k12-lesson-differentiation` social studies lessons?**

A: Yes. The social studies reference of Anthropic's skill requires each student worksheet to end with one open-ended or reflective prompt, and it is not optional for any of the three tiers (Below, At and Above). One example is "Whose perspective is missing from these sources?" and another is "How does this connect to something happening today?" The prompt is stored as `shared.reflect_prompt`. It must also be named in each tier's Worksheet tasks line in the teacher plan, because a printed task that the plan never mentions counts as a failure.